**Reading the result of a tunnel certificate listing**

Code that parses an MCP tunnel's certificate list from the deprecated Admin API beta route `GET /v1/organizations/tunnels/{tunnel_id}/certificates` (superseded by `/v1/tunnels` on the Claude API) looks in two places. The certificates themselves arrive as an array of `BetaOrganizationTunnelCertificate` objects under the key `data`. Whether anything remains is signaled by a value that is either `null`, meaning no more results, or an opaque cursor string such as `"page_MjAyNS0wNS0xNFQwMDowMDowMFo="`. That second key is `next_page`.